Under 30 minutes is how long it took one startup to connect Claude Tag for self-serve analytics, but only after three guardrails existed: a semantic layer of agreed definitions and metrics constraining the SQL, CI gating the builds, and a process for agreeing on definitions. The company's CTO credited those guardrails for its trust in the output and warned that without them "you get confident-looking wrong answers." That CTO is Piers MacDonald of Orderful, quoted in Anthropic's Claude Tag guide for startups.